Each click on a Claude sign-in button, which a developer places on the product's login page for signing in with Claude (beta), starts three actions. The app sends the user to Claude, exchanges the returned code for an ID token, and finds or creates the account. A desktop, mobile or CLI app that waits for the result must not get it from the developer's back end, such as by polling, because someone else could sign in as the user.